**Designing the "Claude is thinking" area of our product. Summary, titles, or progress updates: which do I choose, and can I stack them?**

Decide by what the user should see while Claude works through a Messages API request:

- Thinking titles (beta) give a short status line during the reasoning, without the reasoning itself.
- A thinking summary is the option when you want to show the reasoning.
- Progress updates show only the notes between tool calls.

Titles and summaries can't be combined on one request. A title occupies the place of the summary in each thinking block, so you get one or the other. Choosing titles means streaming the request, setting `thinking.display` to `"titles"`, and sending the `thinking-display-titles-2026-12-01` beta header on a Claude 4 or later model.